Extended thinking, the deprecated `budget_tokens` mode of the Claude Messages API, has two pitfalls around caching. First, a budget that changes from one request to the next causes cached messages to miss, so pick one value and hold it for the whole conversation. Second, cache pre-warming is incompatible with the mode. The reason is that a request whose `max_tokens` is 0 can't include a thinking budget.